Where Claude traffic is routed depends partly on the endpoint type a cloud platform offers. A multi-region option, alongside global and regional ones, is found on Claude Models on Google Cloud (Google managed). For Claude Sonnet 4.5 and later, Amazon Bedrock offers a pair: dynamic routing comes from its global endpoints, and guaranteed data routing comes from its regional endpoints.